**Glossary: terms used in Claude cost-reduction work**

**Eval.** A test that measures the quality of a Claude-powered app's output. Whether the app has one determines which cost procedure applies.

**Eval-driven cost-reduction search.** A procedure for an app whose central goal is to spend less while holding quality equal or improving it. It assumes that an eval already exists. The typical occasion is a migration from an older model and prompt to a current one.

**No-eval checklist.** The alternative for an app with nothing to score quality against. Its levers run in this sequence: caching, input trim, agent-loop hygiene, output, batch, effort, and model last. The model sits at the end because, with no measurement of quality, swapping it is the riskiest change on the list.

**Cell.** One pairing of a model with an effort level. The set of pairings is called the model × effort surface. A stronger model at lower effort can turn out to be the cheaper cell, and an eval is what lets a developer detect this. For that reason the eval-driven search explores model and effort early, while the no-eval checklist postpones the model. The difference in order is deliberate.

**Benchmark figure.** A number quoted in guidance on these searches, such as the size of a gain from some change. Unless it is marked as a practitioner report, it reflects measured behavior on representative benchmark evals. Its purpose is to suggest the shape of the results to expect. It does not replace a measurement, so every such number has to be re-measured on the app's own eval.